Eighty customer success reps need the same monthly AI allowance, and Nadia has been typing the identical dollar amount into one account after another. She is on number twenty-three.

A group spend limit in Claude Enterprise does this in one step. It assigns a per-user monthly spend limit to an entire group, so every member inherits the same limit without it being set individually. It is the most scalable way to manage consumption in mid-to-large organizations, and it is where admins should start.

Nadia goes to Organization settings → Usage → By group/tier and sets the group's limit to a specific dollar amount or to "Unlimited." The amount applies to each rep separately; one shared monthly amount for the whole group would be a pooled budget, a different option. Individual limits always override group limits, so the twenty-three she already typed will still take precedence for those reps.